Compacting a conversation while the thinking in its kept turns remains valid is possible beyond the Claude API itself. Claude in Amazon Bedrock (`bedrock-mantle`), Microsoft Foundry, Google Cloud Vertex AI and Claude Platform on AWS offer it too, with model coverage that depends on the platform. The feature behind this is the append-only form of on-demand compaction, a beta enabled with `compact-2026-09-04`.